# Troubleshooting: empty and null fields in Compliance API chat listings

The Claude Compliance API endpoint `GET /v1/compliance/apps/chats` returns one metadata object per chat in its `data` array. Several fields in that object can be blank in a normal response. Each symptom below has a known explanation.

### The chat has no `name`

Check `deleted_at`, which is either a date-time string or null. A deleted chat carries its deletion timestamp there. Whenever `deleted_at` is set, `name` comes back empty, and so does `tags`.

### `tags` is `{}` although the chat was tagged

The field maps each tag key's text to its value's text, and it covers only the tags placed on the chat itself. Tags that belong to a project are left out. Four situations produce an empty map:

- The chat has no tags.
- `deleted_at` is set.
- The chat is currently in a project.
- The chat's tags aren't served.

Looking at `deleted_at` and `project_id` helps with the second and third cases. An empty map by itself is not proof that the chat is untagged.

### `user` is null

Normally this is an object holding the `id` and `email_address` of the person who created the chat. It becomes null when two conditions hold together: the API key is restricted to one organization, and the creator has stopped being a member of that organization. Code that reads `email_address` has to test for null first.

### `model` is null

The field names the model selected for the chat, such as `claude-opus-5`. Legacy chats that never had a model recorded may show null instead.